The investment bullets on page 1 of the initiating-coverage skill's report, in Anthropic's anthropics/financial-services repository, number 3-4. Each one uses the ■ character, carries a bold topic header plus 3-5 sentences, and leads with key numbers. The skill's example bullet opens with this line:

```
■ **Vertical SaaS leadership and regulatory moat should enable $50bn+ TAM by 2030.**
```

TAM here means total addressable market. The financial summary table on the same page spans 2-3 historical years and 2-3 projected years, with "A" marking actual years and "E" marking estimates.